**Q: I'm a first-year science teacher, and the labels for extension types in Anthropic's `k12-lesson-differentiation` skill are new to me. What do engineering application, counter-phenomenon and quantification actually ask students to do?**

These are three of the extension types that the skill's science reference accepts for above-level students.

An engineering application has students design a solution using the science concept from the lesson. A counter-phenomenon, also called an anomalous case, presents a situation where the phenomenon behaves differently, which requires students to generalize. Quantification connects the qualitative explanation to a mathematical relationship, and it is listed for grades 3+.

Each of them can meet the skill's test for an above-level extension, which is that the task must require new thinking the at-level student isn't already doing.